**Routing interaction webhooks from Zoom chatbot buttons**

When a Zoom Team Chat chatbot app receives an interaction webhook, it needs something to route on so that the right handling runs. The team-chat skill in the partner-built Zoom plugin for Claude flags this as a common pitfall of building message cards, the Chatbot API's card-like JSON messages. Its instruction concerns the buttons, which are placed in `actions` blocks within `content.body`: each one has to carry a routable `value`.